`description`, `prompt`, `tools` and `model` each control one aspect of a subagent, a separate agent instance defined in the Claude Agent SDK. The `description` tells Claude when to use the subagent. The `prompt` defines its behavior and expertise. The `tools` array restricts what it can do. The `model` value overrides the default model for that subagent, for example with `"sonnet"`. This Python definition sets all four:

```python
from claude_agent_sdk import AgentDefinition

reviewer = AgentDefinition(
    description="Use for quality, security, and maintainability reviews.",
    prompt="You are a code review specialist.",
    tools=["Read", "Grep", "Glob"],
    model="sonnet",
)
```